**Scrolling measured in wheel clicks**

When Claude scrolls a desktop, the distance is counted in clicks of the scroll wheel, and the movement goes up, down, left or right. Three clicks downward at the cursor's present location need only two fields:

```json
{ "scroll_direction": "down", "scroll_amount": 3 }
```

Adding `coordinate` as `[x, y]` makes the scroll happen at that point, and adding `text` holds modifier keys during it; both are optional. This is the input of `scroll`, one of the member tools in the computer use toolset `computer_toolset_20260801` on the Claude API.